**Worked example: a 2L finishes the law-student cold-start interview**

Consider a hypothetical second-year student, not in bar prep, who runs `/law-student:cold-start-interview`, the setup skill of the law-student plugin in Anthropic's claude-for-legal repository. She shares six items: two outlines, three syllabi and a graded essay. The skill's instructions lead to the following.

**A contradiction.** She called herself a "drill-me" learner, the style in which Claude questions and pushes back without giving answers, but later said "I panic under pressure." Re-reading her answers before writing the config, Claude is to put both statements in front of her and ask which governs her default learning style.

**A drift and a gap.** She abbreviated one class two different ways, so Claude confirms the final value, as it would for a professor name or date that changed. One class has no exam format, and she named a bar jurisdiction without a target date. Claude offers to fill those now instead of leaving them for `--redo`.

**The count.** Six is fewer than 10, so a `> LIMITED DATA` note goes at the top of her plugin config, under the written-on date. It states that the profile was written from 6 materials and recommends re-running `/law-student:cold-start-interview --redo` once she has gathered more outlines, graded essays or old exams.

**A first task.** She named no first task and accepts the offer to see the plugin's capabilities. The list closes by suggesting `/law-student:case-brief` on her next assigned case, which will show whether the brief format fits how she really studies.

**A plan.** Because she is a regular student, the skill suggests planning before drilling, holding that plans beat cold-drilling for a semester. `/law-student:study-plan` would schedule her drilling, outlining and practice exams from her classes, exam dates and weak areas.